"Runbook: OOMKilled / OutOfMemoryError", a sample runbook in Anthropic's claude-cookbooks repository, begins its triage by establishing what killed the container. Step 1 reads: "Confirm the kill is the kubelet OOM killer (exit 137) and not an application-level limit." OOM stands for out of memory, and the kubelet is a Kubernetes component. Only after this confirmation does the runbook, which is example data for the Claude Managed Agents cookbooks, move on to the service's deployment manifest and its container memory limit.